Linear and time-decay attribution, as described by the performance-report skill in Anthropic's marketing plugin, both spread credit for a conversion across marketing touchpoints. Linear attribution gives every touchpoint equal credit, which represents all channels fairly but does not reflect their relative impact. Time-decay attribution gives more credit to touchpoints closer to the conversion. It offers a balanced view favoring recent interactions, though it may undervalue awareness.